**Claude Memory Defaults Compared by Plan**

Whether Claude's Memory feature is active at the outset depends on the plan. The Claude changelog entry that announced memory across chat and Cowork in the cloud divides the six plans it names into two groups.

| | Free, Pro, Max, Ultra | Team, Enterprise |
|---|---|---|
| Starting state for a user | On by default | Off until the user turns it on |
| Admin role named | None named | Admins control availability in Organization settings |

In the first group, a person on Free, Pro, Max, or Ultra has memory on without switching anything. In the second group, two parties are involved. Admins of a Team or Enterprise organization determine in Organization settings whether memory is available, and each individual user then has memory off until choosing to turn it on.

Having memory on is separate from having sensitive subjects in it. Topics such as health or beliefs stay out of Claude's memory unless the user enables "Include sensitive topics in memory". A Pro user whose memory is on by default would therefore still need to turn on that setting before such topics are included.

The place to see what has been retained is Settings > Your Claude, where the Topics list shows everything Claude remembers and lets the user edit or delete any item.